**Who can connect a Claude Tag gateway, and where**

Connecting a gateway, the service you run so that Claude Tag can call internal systems with an identity token, is limited to organization Owners and to admins holding full Claude Tag management permission. With one of those roles, open the admin settings, look for **Claude Tag** in the sidebar, and choose **Federated agent access** (claude.ai/admin-settings/claude-tag/federated-cloud-access). The section to use on that page is named **Gateways**.